Halfway through setting up the litigation-legal plugin from Anthropic's claude-for-legal repository, a counsel at a construction firm notices that nobody has asked how stern his letters demanding payment should be or who signs them. That omission is deliberate. The `/cold-start-interview` skill marks demand-letter practice as not asked during setup: demand posture, meaning tone, time limits, marking and signer, is set per matter. `/litigation-legal:demand-intake` and `/litigation-legal:demand-draft` ask when they need it. The skill's stated reasoning is that those calls depend on the relationship, the amount and whether litigation is likely, and that a practice-level default tends to mis-calibrate the specific letter. He will face those questions for each dispute when a letter is being prepared.